Claude Mythos 5.2, rather than Claude Mythos 5, holds the position of current Mythos model. Anthropic publishes a migration guide with a part devoted to this move, and it explains what changes when an application goes from Claude Mythos 5 to Claude Mythos 5.2. Claude Mythos 5 itself remains Active for organizations verified through Anthropic's verification programs.